Four tools come with a Claude marketplace plugin that opens energy market research and data to AI agents: `get_timeseries_data`, `get_publications`, `get_insight_and_data`, and `get_ea_live_posts`. The connector they belong to draws on timeseries data, research publications, and EA Live posts, which hold analysts' intraday market commentary. All four tools are part of the Energy Aspects connector for Claude.